# Code review: a custom adapter's `state.json` draft

A contributor wrote a custom adapter for the hillclimb eval report tooling. An adapter reads a run directory and produces `state.json`, the only handoff to the renderer that builds `report.html`. The draft output had this outline:

```ts
{
  schema: "v2",
  source: { path, nFiles, content_sha, generated_at },
  metrics: Metric[],
  variants: Variant[],   // v1, then baseline
  examples: Example[],   // failing rows only
  strtab: { [key]: string },
}
```

**Schema identifier.** The value should read `"hillclimb/v2"`.

**Naming.** Fields in this JSON format use `snake_case`, so `nFiles` has to become `n_files`.

**Provenance values.** The `source` object is optional and appears as a grey header bar. Please confirm that `path` is the relative path of the data directory, that `generated_at` is ISO 8601, and that `content_sha` is a sha256 taken over sorted (relpath, file-sha) pairs.

**Variant order.** Arrays preserve order, and `variants` is defined with the baseline first. Swap the two entries.

**Example coverage.** `examples` must contain every row in the eval set, so drop the filter that keeps only failures.

**String table.** Remove `strtab`. It exists solely in the data embedded in `report.html`, where repeated transcript strings of 1 KB or more are stored once and referenced as `"\u0001S:<key>"` for `hc-adapt.js` to resolve at load. It never appears in `state.json`.